**My code compares `config.mode` to the string "organization" for our Claude Code managed settings, and it never matches. Isn't mode a plain string?**

No, `mode` is an object, and the value you want sits in its `type` field. In the response from `GET /v1/organizations/claude_code/managed_settings/configuration`, `mode` tells you how the organization serves Claude Code managed settings, and its `type` is one of two values, `organization` or `rbac_groups`. For example:

```json
"mode": {
  "type": "organization"
}
```

Compare against `mode.type` rather than `mode` itself. The endpoint belongs to the Claude Code Managed Settings API, a beta for Claude Enterprise organizations, so send `anthropic-beta: ce-claude-code-managed-settings-2026-10-06` with the request.